**Only one team should have it, so the switch stayed off**

Hannah, an Owner at an architecture studio, wants only the marketing team to use Cowork in their Claude Enterprise organization. She left Cowork off for the organization, granted it in the marketing team's custom role, and now nobody in marketing can open it.

The organization-level toggle has to be on, even when only some members should have the feature. It works as a main switch: while it's off, no one can access the feature, regardless of role. Custom roles, the permission sets assigned to groups of members whose role is "Custom," only decide who gets access underneath that switch. Hannah should turn Cowork on in Organization settings, a step that requires the Owner role, and keep the grant in the marketing role. Both settings must be on for those members to get access.